**Worked example: pinning a commit so the right skills load**

A team keeps skills in the `.claude/skills` directory at the root of a public GitHub repository, and runs a Claude Managed Agents (beta) session against that repository many times. They want each run to start from the same code and the same skills.

The link between the two comes from timing. Mounting a repository also loads the skills in its root `.claude/skills` directory, and discovery happens once per session, using the repository state checked out at session start. The `checkout` field therefore decides which version of the skills a session gets.

`checkout` takes two forms. A branch is written `{"type": "branch", "name": "main"}`, and a commit is written `{"type": "commit", "sha": "..."}`. Left out, it falls back to the repository's default branch. The team chooses a commit. This resource goes in the `resources` list of `client.beta.sessions.create` in the Python SDK, with the real SHA in place of the ellipsis:

```python
{
    "type": "github_repository",
    "url": "https://github.com/org/repo",
    "mount_path": "/workspace/pinned",
    "checkout": {"type": "commit", "sha": "..."},
}
```

They also set `mount_path`, the directory under `/workspace` that receives the clone. Had they omitted it, the location would have been `/workspace/<repo-name>`, which is `/workspace/repo` for this URL.

After the first run, the team benefits from caching: GitHub repositories are cached, and subsequent sessions using the same repository start up more quickly.